**Q: Switching an error code sounds like a breaking change. Didn't moving MCP's missing-resource error from -32002 to -32602 hurt clients?**

SEP-2164, the Model Context Protocol (MCP) proposal created on 2026-01-28 that made this switch, acknowledged that it changed what the specification said, but it rated the practical impact on clients as minimal. Its reasoning rested on how SDKs behaved at the time: only 5 of 10 returned `-32002`, so no single code was dependable. A client that worked across those SDKs was already doing one of two things, either recognizing several codes or handling every error generically. For the transition, the proposal also said clients SHOULD accept both `-32602` and `-32002` as resource-not-found.